Graduate student Elena asked Claude Code to keep checking on her simulation job at whatever pace seemed sensible. The job has finished, and she wants the check-ins to end right now without closing her terminal.

What she started is a self-paced loop: a `/loop` given a prompt but no interval, so Claude chooses the delay before each iteration. While the loop is waiting for its next iteration, she presses `Esc` on an empty prompt. Alternatively, `Ctrl+C` stops it while Claude is idle. Either way, Claude Code shows a `Pending wakeup cancelled` notice to confirm.

One exception applies: in a background session she has attached to, `Ctrl+C` doesn't stop the loop, so `Esc` is the key to use there. These shortcuts don't stop fixed-interval loops such as `/loop 5m`, which she would ask Claude to cancel.